The owner of a small practice asks a plain question before her staff start using Anthropic's advisor plugin: if someone acts on a draft it produced, who answers for the result? The Claude for Financial Advisors disclosure places that responsibility on the users. They remain solely responsible for all investment decisions, client communications, supervisory review and recordkeeping, and for compliance with applicable laws, regulations and firm policies. The disclosure also says what Anthropic does not do: it does not monitor, supervise or assess the suitability, legality, appropriateness or compliance of actions taken based on outputs. So when one of her advisors sends a follow-up note or acts on a portfolio review, Anthropic is not checking that step.